**Q: On Bedrock, I figured `workspace_id` takes a `wrkspc_` ID, and that Terraform would make the project or at least validate it. Right?**

Neither assumption holds. When the Anthropic Terraform provider runs with `platform = "bedrock"` (Claude Managed Agents on Amazon Bedrock), `workspace_id` names the Amazon Bedrock project. Its value is either `default` or an ID beginning with `proj_`, such as `proj_01AbCdEf23GhIj`. Omit the argument and it falls back to `default`.

The provider performs no check that the project exists, so confirm the ID yourself. A nonexistent project makes a run that reads or deletes a resource stop with `Cannot tell whether the resource exists`. The provider also won't create Amazon Bedrock projects or IAM roles, so set those up outside it.